**Decision guide: responding to output from the employment-legal plugin**

This guide covers the Employment Counsel Plugin (`employment-legal`) in Anthropic's Claude for Legal repository and follows the plugin's README. The plugin works from a practice profile, the file that stores the user's configuration, and the README states that this profile improves with use instead of staying fixed.

**A skill reports that its output used a default.** The plugin's skills are designed to tell the user when a default was applied that should be tuned. The user can respond by telling a skill to record a new position, by editing the profile by hand, or by running setup again.

**The user wants to edit the profile directly.** The file is located at `~/.claude/plugins/config/claude-for-legal/employment-legal/CLAUDE.md`, and it survives plugin updates.

**The user prefers to re-run setup.** Setup is the cold-start interview, invoked as `/employment-legal:cold-start-interview`. It learns the jurisdictional footprint and escalation rules from the handbook and termination memos.

**Wage/hour Q&A flags a close call.** The question goes to a person. The skill, `/employment-legal:wage-hour-qa [question]`, cites the applicable rule but marks close calls for human review, and the README cautions that classification decisions have consequences.

**A termination review has finished.** The conversation with HR and the manager still has to take place, because the README says that termination review does not replace it. What `/employment-legal:termination-review` provides, as the README puts it, is "a checklist that catches the thing everyone forgot."

**Any output is about to be relied on.** Each one is a draft for attorney review and not a legal conclusion. Consequential actions such as filing, sending and executing are gated behind explicit confirmation.